**Planning a job that sends about 500 base64 site-inspection photos in a single Claude API request. The count is allowed for my model. Anything else to check?**

Check the total payload. The first-party Claude API caps a request at 128 MB, other platforms set their own caps, and base64 photos can fill that long before you reach the 600-image maximum.

Uploading each photo through the Files API helps: you get back a `file_id`, and the request carries that reference in place of the image bytes. Amazon Bedrock and Claude Models on Google Cloud (Google managed) accept only base64 sources, so this route is closed there.

File references aren't a full fix. Many large images can still fail short of 600, so reduce dimensions or file sizes, for example by downsampling, before you upload.